# Decision guide: which Amadeus Travel Builder component handles your input?

Amadeus Travel Builder, a plugin for Claude, includes six components for writing application code against the Amadeus Travel Builder APIs: `activity-search`, `airline-code-lookup`, `airport-city-search`, `city-search`, `flight-search` and `nearest-airports`. When an app has a code, a keyword or a coordinate to resolve, the kind of value points to the component.

**The value is an airline code.** Choose `airline-code-lookup`. It covers code that resolves IATA or ICAO airline codes, two kinds of identifier for airlines, to airline business names and common names. A single code can be looked up alone, and many can be resolved in a batch.

**The value is text that might be an airport or a city.** Choose `airport-city-search`. It covers a unified typeahead, a search box that suggests results while the user types. The keyword search runs across airports and cities by name or IATA code, and matches are ranked by traveler traffic.

**The value is a point on a map.** Choose `nearest-airports`. It converts a latitude/longitude pair into airports inside a radius that the app configures, up to 500 km, with ranking by relevance.

IATA codes appear in two of these cases, so check what the code identifies. An IATA code for an airline belongs with `airline-code-lookup`, while an IATA code typed to find an airport or city belongs with `airport-city-search`.

For cities alone, fares, or tours and activities, look to the other three components: `city-search`, `flight-search` and `activity-search`.